**I'm fairly sure the Slack plugin in the claude.com marketplace hooks Claude Cowork up to Slack through Slack's official MCP server. Have I got that right?**

Yes, that is how it works. The Slack plugin links Claude Cowork directly to your Slack workspace, and the official Slack MCP server is the route it uses for that link. Two details in the plugin's marketplace listing are worth keeping straight. The product on the Claude side is Claude Cowork, and the server in the middle is described as the official one for Slack. The listing also calls the connection to the workspace direct.